Which of its trusted token signers can a script safely plan to edit? A developer at a car-wash membership app asks this while designing a tool that pushes settings from a config file to Claude Platform.

In Workload Identity Federation (WIF), each signer is a federation issuer. The Admin API reads one with `GET` and updates one with `POST`, both on `/v1/organizations/federation_issuers/{issuer_id}`. The update has a limit that depends on the federation rules that the issuer backs, which bind it to service accounts. An OAuth caller cannot update an issuer if any of those rules has an `oauth_scope` other than `workspace:developer` or `workspace:inference`.

The app's GitHub Actions issuer backs the `org:admin` rule used by its automation, so the tool cannot update that issuer. A second issuer backs only `workspace:inference` rules and remains editable. The Python SDK shows an issuer's rules:

```python
rules = client.organization.federation.rules.list(
    issuer_id="fdis_01ABCDEFabcdef0123456789XY"
)
```